**Q: Can I send `"severity": "high"` in a PagerDuty Events v2 alert?**

`high` is not one of the listed values. The `severity` field sits inside the `payload` object of a `/v2/enqueue` event, and the endpoint reference in the claude-tag-plugins `pagerduty-api` skill gives it four options: `critical`, `error`, `warning` or `info`. The reference writes the choice like this:

```
"severity": "critical" | "error" | "warning" | "info"
```

In that same reference, `high` and `low` appear as incident urgencies, for example in the `urgencies[]` parameter of `GET /incidents`. For an Events API v2 payload, choose one of the four severity values.